After opening a pull request, an open-source maintainer refreshes the page all afternoon, waiting for checks to fail or for a reviewer to comment, and then pushes small fixes by hand.

The Claude Code command `/autofix-pr [prompt]` takes over that watch. It spawns a cloud session that watches the current branch's PR and pushes fixes when CI fails or reviewers leave comments. It requires the `gh` CLI and access to cloud sessions.

```
/autofix-pr
```

The command picks its target from the checked-out branch: it detects the open PR with `gh pr view`. This matters when the maintainer wants a different pull request watched, such as a contributor's. The optional argument is a prompt with instructions for the cloud session, and the way to select another PR is to check out that PR's branch first and then run `/autofix-pr`.